A Developer API key for browser-based development with the Anthropic TypeScript SDK should meet three conditions. It is scoped to one workspace, that workspace holds no production data, and the key gets a short expiration, which is set when the key is created. This setup is for developing or debugging Claude API calls in a browser on your own computer. Otherwise, including for internal tools, the calls belong on your own back end.